**The grader's footprint on the Managed Agents event stream**

Every session in Claude Managed Agents (beta) publishes events, which a client follows with `sessions.events.stream` or reads with `sessions.events.list`. Most have `agent.*` or `session.*` types. A session that is running an outcome, meaning a task with a rubric that a separate grader scores after each iteration, adds three more types to that same stream. They arrive interleaved with the ordinary events, so a client reads them where it already reads everything else.

The first is `span.outcome_evaluation_start`. It marks the moment the grader begins scoring, and it names the `outcome_id` and the `iteration`. Iterations count from zero, so the first piece of work to be graded is iteration 0 and the third is iteration 2.

While scoring is under way, the stream carries `span.outcome_evaluation_ongoing`. This is a heartbeat identified by `outcome_id`. It shows that the grader is active and reveals nothing of its reasoning, which stays opaque to the client.

The third, `span.outcome_evaluation_end`, reports that the grader has finished one iteration. It has the richest payload of the three:

- `outcome_evaluation_start_id`
- `outcome_id`
- `iteration`
- `result`
- `explanation`
- `usage`

Among these fields, `result` governs control flow, since its value decides whether the agent works again or the outcome stops. An end event closes one iteration's evaluation and does not necessarily close the outcome. An outcome that needs two revisions before it passes produces end events for iterations 0, 1 and 2, all under one `outcome_id`.